**I'm new to this. What happens if I run the Claude API orchestration mode script in Python and forget to give it a task?**

It falls back to a built-in task. The script, in which `claude-opus-5-6` can split work across parallel subagents, reads its task from the first command-line argument, `sys.argv[1]`. With no argument, the agent is asked to look through the current directory and review it thoroughly, covering its purpose, its code-quality problems, and specific improvements:

```python
task = (
    sys.argv[1]
    if len(sys.argv) > 1
    else "Explore the current directory, then give a thorough review: what it does, "
    "code-quality issues, and concrete improvements."
)
```

The bash tool has no sandbox, so even this default run executes model-written commands directly on your machine.